For a Claude Console organization that has Enterprise Frontier Safeguards (EFS, beta), including one on Claude Models on Google Cloud (Anthropic managed), the Compliance API records activity and has no self-service off switch. Its reach doesn't follow the organization hierarchy: when the organization sits under a parent organization, neither that parent nor the other organizations under it get the Compliance API by way of that relationship.